# Worked Example: Turning a `.claude` Directory into a Claude Code Plugin

Lewis has a `.claude` directory that reviews the SVG Splitter repo well. He wants to package it as a plugin, Claude Code's installable unit for sharing a setup, named `svg-splitter-review`.

**Copy the pieces.** Nothing has to be rewritten. Lewis copies each component into the plugin's own folder at its conventional path:

```text
svg-splitter-review/.claude-plugin/plugin.json
svg-splitter-review/skills/<skill-name>/SKILL.md
svg-splitter-review/agents/<agent-name>.md
svg-splitter-review/hooks/hooks.json
svg-splitter-review/.mcp.json
```

**Move the hooks.** Hooks are the one piece that leaves `settings.json`. Lewis copies the `hooks` object from that file into `hooks/hooks.json`. Claude Code discovers everything else by directory convention.

**Add a manifest.** This file is optional, since Claude Code finds the components without it, but Lewis records the name, version, description and author in `.claude-plugin/plugin.json`:

```json
{
  "name": "svg-splitter-review",
  "version": "0.1.0",
  "description": "Reviews the SVG Splitter repo",
  "author": {
    "name": "Lewis Menelaws"
  }
}
```

**Try it before sharing.** The `--plugin-dir` flag starts a session with the plugin's folder:

```
claude --plugin-dir ./svg-splitter-review
```

During this test, Lewis notices every hook firing twice. That is expected, because the hooks now exist both in the plugin and in his original `settings.json`.

**Clean up.** With the plugin confirmed working, he deletes the originals from `.claude` and removes the `hooks` object from `settings.json`. The hooks now come only from the plugin, and it is ready to share with the team.